**Scripting network rules for a logistics team's assistant**

An engineer at a freight company keeps a spreadsheet of which websites Claude may contact from the dispatch channels, and she wants a script to apply those rules instead of relying on people to remember them.

The Claude Tag API fits this job. It manages the domain entries of a Claude Tag Bundle, where each entry allows or blocks Claude's network requests to the hosts it names. Before she writes any code, she should confirm two conditions. First, the API is available to Claude Enterprise organizations only, so the freight company must be one. Second, the API is in beta, and its beta header is `experimental-claude-tag-2026-10-21`. In the Python SDK, the calls sit under `client.beta.organization.claude_tag.bundles.domains`, with methods that include `create`, `list`, and `retrieve`.